**Both timestamps use the same format, so one formatter covers `created_at` and `accessed_at`, right?**

They share RFC 3339 UTC with a `Z` suffix, but the fractional digits follow different rules in the Access Transparency transparency log (beta). `created_at` shows no fraction when its microseconds are zero and exactly six digits otherwise. `accessed_at` shows zero, three, six, or nine digits, whichever is the shortest that keeps its nanoseconds exact. Half a second is therefore `.500000Z` in `created_at` and `.500Z` in `accessed_at`.

These rules matter only when you re-derive a timestamp from another representation, and the result has to reproduce the served rendering exactly. The leaf takes every string value, both timestamps and `reason_code` included, byte for byte as the Activity Feed served it, so keeping the original strings avoids the problem.